**Getting a specific JSON structure, or calling client-side code, with the Claude API**

One developer needs model output that follows a particular JSON structure, for example an object with a string field named `ticker`. Another is building a workflow in which functions run on the client side. A single Claude API feature can be used for both needs. A definition's `input_schema` describes the shape of the `input` that the model will produce in `tool_use` blocks, and the feature is called tools.